Two habits can undermine a system that stores Claude Haiku 5.5 conversations and resumes them later. One is modifying a past turn before the next request, such as rewording an old user message. The other is resuming through an account that neither produced the conversation nor is linked to the account that did. Both affect the thinking blocks that are sent back: edits invalidate them, and an unlinked account can't use them. Append-only history and replay through the producing account avoid both problems.